# Single-Agent and Multi-Agent Systems: Basic Definitions

Anthropic's article "Building multi-agent systems: When and how to use them", published January 23, 2026 and covering Claude Platform and Claude Code, distinguishes two architectures for work done by large language models (LLMs).

A **single-agent system** runs one LLM in one context window with all the tools. A **multi-agent system** runs multiple LLM instances, each with a separate conversation context, coordinated through code. Every agent takes a distinct slice of the task: a subagent might research while an orchestrator plans. Dividing the work protects context, enables parallel work and allows a degree of specialization that one agent cannot sustain. The split adds capacity, but it costs more tokens and more coordination.

Several coordination patterns exist, among them agent swarms, capability-based systems and message bus architectures. The article concentrates on the **orchestrator-subagent pattern**, a hierarchical model in which a lead agent spawns and manages specialized subagents for specific subtasks. Anthropic describes it as a straightforward coordination model and a good starting point for teams new to multi-agent systems.

Anthropic nonetheless argues for beginning with one agent, because a well-designed single agent with appropriate tools can accomplish far more than many developers expect. As of January 2026, the company said, multi-agent systems were often applied where a single agent would perform better, although this calculus continues to evolve as models improve. It reported having seen teams spend months on elaborate multi-agent architectures and then discover that improved prompting on a single agent achieved equivalent results.